**Three kinds of tool that must stay off `always_allow`**

`always_allow` is a tool permission value in Claude Managed Agents (beta) that should never be combined with powerful tools on an agent that reads untrusted input. Three kinds of tool fall under the restriction: those that write files, those that run commands, and those that change records. To apply it, look at which tools and which credentials the agent holds at the time it reads such input, and take `always_allow` off any tool in those groups.